**Who, what, when and where of a served subpoena**

Responding to a subpoena starts with knowing who issued it (a court, an agency or counsel), which party requested it, and what case caption it bears. Next comes what is sought: document categories in a numbered list and, for a deposition, Rule 30(b)(6) testimony topics. Timing covers the production date and the response or objection deadline calculated from the service date. Reach covers the custodians, locations and systems implicated, plus the custodian of record who serves as the company's witness or signatory. Claude is directed to pull all of these by the `subpoena-triage` skill in Anthropic's litigation-legal plugin (claude-for-legal repository).